During a code review, a senior engineer named Tomasz asks how a tutoring platform's Zoom sign-in knows that a returning request belongs to the login that the user actually started. The Zoom plugin's OAuth guide answers with the `state` parameter, which it says is required in User Authorization OAuth to prevent CSRF (cross-site request forgery) attacks.

Before redirecting to Zoom, the example creates a random value and keeps it in the session:

```javascript
const state = crypto.randomBytes(16).toString('hex');
req.session.oauthState = state; // Store for verification
```

Zoom sends the value back along with the authorization code, and the `/callback` route compares the two:

```javascript
const { code, state } = req.query;

if (state !== req.session.oauthState) {
  return res.status(403).send('Invalid state parameter');
}
```

A mismatch ends the request with HTTP 403 and the text "Invalid state parameter" before any token exchange is attempted.